`references/outreach-formats-guide.md` is the reference file listed by the compose-outreach skill of the Common Room plugin, a partner-built plugin in Anthropic's knowledge-work-plugins GitHub repository. It holds detailed format rules, examples and tone guidelines for each outreach channel. The skill has Claude write three clearly labeled formats from the strongest hooks (an email, a call script and a LinkedIn message) and directs it to follow this file while doing so.